The readiness policy is the decision step in the Probe SDK preflight readiness gate, a pre-join check described in the Zoom plugin for Claude. It is applied after the diagnostics on the selected microphone, camera and speaker and after the comprehensive network probe. The policy has three outcomes: `allow`, `warn` and `block`. Next steps are presented along with it, and the meeting or session is launched only when the policy permits.